Books printed a century ago have no ISBN, yet a secondhand bookshop's listing tool sometimes shows one for them. The prompt says "use null when unknown", while the schema demands a string. Running the job again doesn't reliably fix it.

With structured outputs (schema-shaped JSON) or strict tool use (`strict: true` tools), Claude Opus 5.6 can make up a value, or fail to match the schema, when the schema requires something that the source text lacks. A retry might not help. The fix is in the schema: make the field optional or allow `null`. Because this prompt asks for `null`, the schema must allow it. Write that as an `anyOf` listing the original schema and `{"type": "null"}`, in place of `nullable`:

```json
{
  "isbn": {
    "anyOf": [{"type": "string"}, {"type": "null"}]
  }
}
```